**Q: I haven't connected a single tool yet. Someone said business-pulse still works if I just give it a few numbers. Correct?**

Correct. The business-pulse skill in Anthropic's small-business plugin treats having nothing connected as a supported path, not a failure. It tells Claude not to stop or send you off to connect tools, but to ask once, in one short message, for:

- cash in the bank now, and roughly a week ago
- anything overdue, both invoices owed to you and bills you owe
- sales this week versus a normal week, even roughly
- anything already worrying you this week

Claude is then to build the same one-page pulse from your answers, label the source line "owner-supplied, not pulled," and skip any section you had no number for.